# Test plan: the result handler for Claude message batches in PHP

**Code under test.** A handler reads the outcomes of a message batch, which is a set of Claude requests submitted together through the Claude API PHP SDK. `$tickets` is our own array, indexed by the ID that each request was given.

```php
foreach ($client->messages->batches->resultsStream($batch->id) as $entry) {
    $ticket = $tickets[$entry->customID];
    if ($entry->result->type === 'succeeded') {
        saveReply($ticket, $entry->result->message);
    } else {
        logOutcome($ticket, $entry->result->type);
    }
}
```

`saveReply()` and `logOutcome()` are application functions.

**Fixture shape.** A fake entry must mirror a real one. It needs `customID`, naming the request it answers, and `result`, describing what happened. Inside `result`, `type` gives the outcome, and `message` holds Claude's response when the request succeeded.

**Cases**

1. *One entry per outcome.* `result->type` takes one of four strings: `'succeeded'`, `'errored'`, `'canceled'` or `'expired'`. Feed in all four. Expect one call to `saveReply()` and three to `logOutcome()`. Spell `'canceled'` with a single `l` in the fixtures.
2. *Shuffled delivery.* A batch doesn't promise to return results in submission order. Reverse the fixtures, then shuffle them, and assert that every reply still lands on the ticket whose ID matches `$entry->customID`. A handler that counts positions fails this case.
3. *Faithful mock.* Give the mocked batches object `resultsStream()`, taking the batch ID, and do not give it `results()`. The PHP SDK has no method by that name, and `resultsStream()` is its only way to fetch batch results. A mock that accepts any method name would let a call to `results()` pass the tests even though the real SDK lacks it.